**Confirming that a Claude Desktop migration is done**

To call a computer done after moving Claude Desktop from a cloud provider such as Amazon Bedrock to Claude Enterprise, an admin needs one or more entries for the organization, each showing a `state` of `complete` or `nothing_to_copy`. A finished computer isn't ready for cleanup. **Settings > Privacy > Import** needs both the old cloud-provider app's data, called Claude (third-party) data, and the deployed `importThirdPartyHistoryIntoOrgUUID` key, so both stay even when `gaps` lists nothing. These entries are in `history-import-status.json`, which version 4.16336.0 and later writes for each user.